The **Connect workload** wizard in the Claude Console creates Workload Identity Federation (WIF) resources such as federation issuers, service accounts and federation rules. When those resources already exist and you move the configuration to infrastructure as code, do not recreate them. List them with the Admin API's WIF endpoints, then import them into your infrastructure-as-code state. In the Python SDK, using an `org:admin` token, listing service accounts looks like this:

```python
client = anthropic.Anthropic()

service_accounts = client.organization.service_accounts.list(limit=20)

for service_account in service_accounts:
    print(f"{service_account.id}: {service_account.name}")
```